**`invalid_request` from the PAR and token endpoints**

`invalid_request` means that a required parameter is missing or invalid when it comes from the pushed authorization request (PAR) endpoint or the token endpoint of Claude Platform OAuth, a beta service. Examples are a missing `state`, a missing PKCE challenge, and a `user_profile_id` that isn't an active user profile in your organization. These two endpoints deliver errors as a JSON body with the fields `error` and `error_description`.